**How to bring a new Square client into Numbers Game – Square**

Numbers Game – Square (listed in the Claude marketplace as NumbersGame MCP Square) books a client's Square sales into QuickBooks Online or Xero. These steps take a new client from connection to the first monthly journal.

1. **Meet the requirements.** The plugin needs a Numbers Game account in which the Square connector is switched on. It also needs a Square account connected to a company.

2. **Ask Claude to get the account ready to book.** The result is one read-only look at four things: the account's locations, its catalog categories with 30 days of sales, its payout destinations, and the ledger accounts still to map.

3. **Choose the income accounts.** When sales are booked, each category goes to the income account that the firm chose.

4. **Ask Claude to book the month's sales.** The plugin produces a summary journal for each location. It covers card and cash takings, gift cards, tips, sales tax, refunds and discounts.

5. **Read the journal before it posts.** The listing states that Claude shows the journal first and posts only the journal you were shown.

The plugin has 24 tools, and every name begins with `square_`. Those whose names refer to onboarding, status, locations, the catalog and mappings are `square_onboarding_assess`, `square_setup_accounts`, `square_status`, `square_list_locations`, `square_list_catalog`, `square_get_revenue_mappings` and `square_remove_revenue_mapping`.